**Platform comparison memo: Microsoft Foundry or Claude in Amazon Bedrock for a preserved-thinking agent**

Our agent replays Claude `thinking` blocks, which stay valid only while the conversation before them is unchanged. It needs to shorten long histories and to gain tools mid-session. Without a newer beta, those changes have no append-only form, meaning no way to make them purely by adding to the history. Two betas add one: on-demand compaction (`compact-2026-09-04`) and in-message tool definitions (`inline-tools-2026-09-15`).

**Compaction.** Both candidates offer the append-only form, in which thinking in the kept turns remains valid; so do the Claude API, Claude Platform on AWS and Google Cloud Vertex AI. Model coverage is not uniform. The Availability section of `https://platform.claude.com/docs/en/build-with-claude/compaction-thinking-blocks` lists models by platform, and an unlisted model should be treated as unsupported there. Claude Fable 5.2, Claude Mythos 5.2 and Claude Mythos 5.1 on Amazon Bedrock fall in that group. The Models API field `capabilities.compaction`, read with the beta header, cannot settle the matter, since it describes on-demand compaction itself and not this form.

**Tools.** Defining a tool inside a message is documented for Microsoft Foundry, along with the Claude API, Claude Platform on AWS and Claude Models on Google Cloud (Anthropic managed). Claude in Amazon Bedrock (`bedrock-mantle`) is not on that list. By-reference tool changes under the beta `mid-conversation-tool-changes-2026-07-01` reach further: those four platforms, plus Claude in Amazon Bedrock (`bedrock-mantle`) and Google Cloud Vertex AI.

**Consequence.** On Microsoft Foundry we can define tools inline, and we still have to look up our model for compaction. On Amazon Bedrock we have by-reference tool changes, and for any change whose beta is missing we either measure the cost and decide, or freeze the content and replay it.